Apple App Store subscribers to Claude Pro, Max, or Ultra keep their personal account open for a few weeks after moving to a Team or Enterprise organization. The account then closes and is deleted under Anthropic's data retention practices. Chats begun in the personal account during that interval usually move to the organization as well, and the organization can access them. Credits purchased after the move are not refunded.